**Q: My understanding is that in Anthropic's "Cyber at the Frontier, Level 1" workshop, Claude is the one asking the questions during threat modeling. Is that right?**

That is correct. In the part of the workshop called "Threat model first," participants have Claude interview them, and Claude then drafts a short threat model. Anthropic describes this threat model as a document that tells you which security findings matter. The exercise comes before the "Find and fix" part, where participants read findings from the Claude Security plugin. Attendees leave the workshop with the threat model started, according to Anthropic's list of takeaways.